`thread_id` is the value in a Claude Tag session's `slack` field that identifies a Slack thread in the Compliance API's list of remote sessions (Enterprise plan, with the API enabled). It is derived from the thread's link: take the number after `p` and put a period before its last six digits. For `https://example.slack.com/archives/C0456EFGH/p1700000000000100`, the `channel_id` is `C0456EFGH` and the `thread_id` is `1700000000.000100`. In a link to a reply, the `thread_id` appears as the `thread_ts` parameter.